Cloud session transcripts in the Compliance API come in two groups, and neither has a default retention period. The first is Claude Tag session transcripts, which your organization controls and which are deleted with their channel or Slack workspace. The second is every other remote session transcript. Your users control those by default, and your organization's retention policy also applies to sessions that Claude starts from a chat.